Where should an operator look for audit entries about a call such as `DELETE /v1/skills/{skill_id}` or `POST /v1/messages/batches` on Claude Models on Google Cloud (Anthropic managed)? The `claude.googleapis.com` service has two audit log types, and Admin Activity is not the one for these calls. Routes for Messages, message batches, models, files and skills all use the default type, whose logs need turning on: Data Access.